AVEVA/OSIsoft PI is one of four historian/SCADA systems named in `known-systems.md` of the Claude for Manufacturing plugin, alongside Ignition, Wonderware and Kepware. The file says this category is usually on-prem and firewalled. PI receives the access-tier rating "3 in theory, 7 in practice": the PI Web API exists, but the historian is usually firewalled with no external route. Ignition is rated Tier 3 or 4, because it can be reached through its web API or by direct SQL against its database.